**What happens when the Anthropic C# SDK has nothing to authenticate with?**

*We're moving to Workload Identity Federation and want to strip the hardcoded key out of our .NET app. Will calls break if both `ApiKey` and `AuthToken` are left empty?*

Leaving those two properties unset doesn't by itself break anything. `AnthropicClient` can locate a credential from Workload Identity Federation or from a CLI sign-in, so neither property is mandatory.

The real requirement is that some credential exists. A client that has none gets a 401 error back from the Claude API. During a migration like yours, several sources may be present at once, and the SDK's credential precedence settles which one wins. You can still pass a credential yourself: an access token in `AuthToken`, or a Developer API key in `ApiKey`.